An engineering director wanted assurance that nobody had altered the old code to make the comparison come out even, and that no open decision had been closed without her.

The proof pack produced by `/code-modernization:modernize-verify`, in the Code Modernization plugin for Claude Code, addresses both. The pack is the script-built evidence that gives each module its verdict. It checks by itself that `legacy/` is untouched, comparing file times against `PREFLIGHT.md`. No version-control tool is run for this check.

The pack also lists the brief's §7 questions and exit criteria that are still unticked. A person decides those, so the command tells Claude never to tick one. She will see them listed as open until someone on her side settles them.